A release engineer working in the `terraform` directory of the Claude apps gateway AWS example (anthropics/claude-code) needs to get the container image into the registry and is unsure which folder Docker should build from.

The build context is `..`, the `aws/` directory, because the Dockerfile's COPY sources are relative to the context: `claude`, `gateway.yaml` and `rds-global-bundle.pem`. He logs in to ECR by piping `aws ecr get-login-password` to `docker login`, builds for linux/amd64, and pushes to the `claude-gateway` repository:

```bash
aws ecr get-login-password --region us-east-1 \
 | docker login --username AWS --password-stdin <account-id>.dkr.ecr.us-east-1.amazonaws.com
docker build --platform=linux/amd64 --provenance=false \
  -f ../Dockerfile --build-arg CLAUDE_BINARY=claude --build-arg GATEWAY_CONFIG=gateway.yaml \
  -t <account-id>.dkr.ecr.us-east-1.amazonaws.com/claude-gateway:<version> ..
docker push <account-id>.dkr.ecr.us-east-1.amazonaws.com/claude-gateway:<version>
```

The two build arguments name the Claude Code binary and the gateway config file that go into the image.